The article loads in his browser, yet a history teacher's Python script gets status 403 every time it downloads the same Wikipedia page. He wants the text so that Claude Haiku can condense it for a lesson handout, and the script never reaches the Claude API call.

The refusal comes from Wikimedia. It asks clients to send an identifying `User-Agent`, the HTTP header that names the program making a request, and it refuses the default python-requests one with a 403. The Claude Cookbook recipe for summarizing web pages sets its own header and passes it to `requests.get`:

```python
import requests

url = "https://en.wikipedia.org/wiki/96th_Academy_Awards"
headers = {
    "User-Agent": "claude-cookbook-example/1.0 (https://github.com/anthropics/claude-cookbooks)"
}
response = requests.get(url, headers=headers, timeout=30)
```

The teacher adds a `headers` dictionary like this one to his download call. When the status is 200, the recipe takes `response.text` as the page content for the prompt to `claude-haiku-5-5`.